Models often have the ability to do more than they show by default, according to the Anthropic authors of "Improving frontend design through Skills" (November 12, 2025). Frontend design was their case: they held that Claude understands design well, yet without guidance this is hidden by distributional convergence, meaning sampling from the most common patterns in training data. Wherever generic output masks broader understanding, they recommended finding the convergent defaults, supplying concrete alternatives, pitching the guidance at the right altitude (neither hardcoded nor vague), and packaging it for reuse as a Skill.